One credential type covers both the older and the newer reporting route for an organization that works in Claude Console (Claude Platform). A script holding an `sk-ant-admin01-...` key, or a different Admin API credential, can read reports from the legacy Usage and Cost API and also from the beta Usage and Cost Analytics API. It cannot reach the legacy Claude Enterprise Analytics API cost and usage endpoints, which are closed to Console organizations. A key with that prefix is called an Admin API key.